Siobhan keeps an inventory table of everything her agency publishes to claude.ai. A teammate pasted several identifiers into the wrong columns, and she needs a way to tell them apart and to confirm that an upload worked.

In the Plugins API for Claude Enterprise organizations, a successful Create Plugin call (`POST /v1/organizations/plugins`) returns HTTP 200 with the Plugin object. An example response shows a distinct prefix for each kind of ID:

```json
"id": "plugin_01JyHfbRkZvD1gW7oTqXc3Ne",
"latest_version_id": "pluginver_01KaZmQpRsTuVwXyZ2b4c6d8",
"marketplace_id": "marketplace_01HxQ3v9KpZ2mTn8RwLc4Ys7",
"served_version_id": "pluginver_01K9wPcHd4Rm2Tx8Vq6Ln3Sb"
```

The Plugin's own `id` begins with `plugin_`, both version fields begin with `pluginver_`, and `marketplace_id` begins with `marketplace_`. Siobhan checks for the 200 and sorts the pasted values by prefix. The newest and served version IDs share a prefix, so she takes those two from their field names.